Every service at a language-learning company ships to Kubernetes as a chart. A developer wants staff to use Claude with the company's lesson-catalog tools, and would rather not add a hand-managed machine that breaks the pattern.

MCP tunnels in Claude Enterprise can be deployed on Kubernetes with Helm, so the tunnel stack fits the existing workflow. The organization needs access to MCP tunnels, which its Anthropic account team provides. Research preview access doesn't carry over.

The developer verifies the release's signatures before installing, because Helm doesn't check them. Unless a step says otherwise, Helm commands use `values.yaml` and the name `mcp-tunnel`, and an install with another name substitutes it in every step and command. A team on Argo CD or `kubectl apply`, including Kustomize, follows the Helm instructions wherever its tool has none of its own. The setup includes a test tool call, which the developer completes as part of the deployment.